**New to this API. After I delete a skill version, do I just get an empty response, or is there something I can log?**

There is a body you can log. The beta Delete Skill Version endpoint of the Claude API, called as `DELETE /v1/skills/{skill_id}/versions/{version}`, returns a `BetaDeletedSkillVersion` object. The example response for HTTP status 200 has three fields, `id`, `skill_version_id` and `type`:

```json
{
  "id": "id",
  "skill_version_id": "skill_version_id",
  "type": "skill_version_deleted"
}
```

The `id` and `skill_version_id` values shown here are placeholders. In this example `type` is `skill_version_deleted`, which labels the object as the result of deleting a skill version.